A top-level `bin/` directory of executables limits a Claude plugin to Claude Code. Claude Code loads it, but chat and Cowork mark it as a component that can't be installed, so both refuse the whole plugin. LSP servers, output styles, themes, and `settings` also load only in Claude Code, with a milder consequence elsewhere: chat and Cowork ignore those components and skip them without rejecting the plugin.